Three colleagues at a growing firm have different jobs for the quarter. The partner wants a new company to put money into, the recruiter wants strong candidates, and the head of sales wants a focused set of businesses to approach. They ask whether one tool could serve all of them.

Specter's listing in the Claude marketplace names those three uses together: "Find your next investment, identify promising hires, or build a targeted prospect list." Specter is a plugin for researching companies, founders and investors in Claude, drawing on Specter's proprietary data and live signals. By the listing's account, the partner would use it to look for an investment, the recruiter to identify promising people, and the sales lead to assemble prospects. Each person describes what they are looking for in plain English within a Claude conversation.